**Exporting gateway telemetry directly to Google Cloud**

Sending telemetry from the Claude apps gateway straight to Google Cloud's OTLP (OpenTelemetry Protocol) endpoint became possible with Claude Code 2.1.284. The export authenticates with the Google Cloud credentials that the gateway has. Destinations for forwarded telemetry are defined under `telemetry.forward_to`, and the release added an authentication option for them:

```
auth: { google: {} }
```